# Keeping traces or keeping your version with Code Mode

Anyone who collects traces from Claude Code and finds that the experimental Code Mode (JavaScript-driven tool calls) won't start because of them has two options. Updating to a version that meets the telemetry settings requirement preserves the traces. Staying on the current version means giving them up by unsetting `ENABLE_BETA_TRACING_DETAILED`, `ENABLE_ENHANCED_TELEMETRY_BETA`, and `CLAUDE_CODE_ENHANCED_TELEMETRY_BETA`. This choice applies when the reason shown in the session or in `/status` includes `OpenTelemetry tracing is on`.